**Keeping Claude Code while limiting cloud or remote use**

An Enterprise plan admin may want a group to use Claude Code without cloud sessions or without remote control. That takes a deliberate edit, because roles that were already granting Claude Code come with both switched on, which preserves what their members could do. The two switches, named Claude Code cloud sessions and Claude Code remote control, sit in the Claude Code part of the custom role's Capabilities tab, and either can be turned off there.